An engineering lead asks Claude to review a notebook for Anthropic's Claude Cookbooks but forgets to say which file. He also wants to know what will happen, and in what order. The cookbook-audit skill in the anthropics/claude-cookbooks repository answers with eight steps.

The audit begins by reading `style_guide.md`, then identifies the notebook, asking the user for the path when none is given. Third come automated checks with `python3 validate_notebook.py <path>`, and fourth a review of the markdown file that the script generates. Step five is a manual read of that markdown against the style guide and rubric, and step six scores each dimension objectively. The seventh step generates the report in the skill's format. The last provides specific examples: concrete improvements with line references, using the style guide's templates.